At a twelve-person furniture workshop, the owner wants a single AI course for everyone. One employee answers customer calls, another keeps the books, a third orders lumber and tracks shipments, and the owner makes the big decisions. He doubts that one course can speak to all four jobs.

"AI Fluency for small businesses," a Claude Academy course, was designed for this spread of roles. Its audience is small business staff working in customer interactions, back-office management, supply chain operations, or leadership. The course explores how the 4D Framework (Delegation, Description, Discernment, and Diligence) applies to common small business tasks. It also considers what implementing AI across a whole small business means. All four people at the workshop fall within the intended audience, so the owner can point each of them to the same course.